**Is there a way to use Zapier from Claude without leaving the tool I'm working in?**

Yes. Zapier is listed as a plugin in the Claude marketplace, at claude.com/marketplace/plugins/zapier. The listing describes what the plugin does in one sentence: "Discover, enable, and execute Zapier actions directly from your client." That covers three steps. You find out which Zapier actions exist, you turn on the ones you want, and you run them, all from the client you are already using. The same listing presents the Zapier plugin as a way to connect apps to your AI workflow, and it includes a link to view the plugin's source.